**I think SentinelOne was also building something on Opus. True? And what do these partner products have in common?**

True. Anthropic said on May 21, 2026 that SentinelOne, BCG and Infosys were also building defensive cyber offerings on Claude Opus, and that it would share more on each as they became available. On what the offerings have in common, Anthropic said every one described in its article "How our partners are putting Opus to work for cybersecurity" runs on the same underlying Opus capability. That capability has three parts: reasoning about code, understanding which exposures translate into real-world risk, and sustaining long agentic workflows.